The Compliance page of the Claude Console, at platform.claude.com/data-controls/compliance, holds the **Compliance API** toggle for Claude Platform on AWS. Switching the toggle on enables the Compliance API, which must be on before you can read Access Transparency events from the Activity Feed. Allow about 1 minute after the change, then send your Activity Feed request again.